**Same JSON, two hashes**

A developer testing canonicalization code for the beta Access Transparency transparency log (Claude Compliance API) can serialize an event that has no optional field once and reuse the result. Prefixing those bytes with one version byte gives one log entry, and prefixing them with the other gives a second entry with a different leaf hash. Once the served event includes a user profile ID as a string in `user_profile_id`, just one candidate remains. The pair in the first case is versions `0x01` and `0x02`, and the lone candidate in the second is version `0x02`.